**`{"role": "user", "content": tool_results}` in Claude API tool use**

`{"role": "user", "content": tool_results}` is the single message that answers parallel tool calls, meaning several `tool_use` blocks (tool requests) returned in one Claude Messages API response. Its content, `tool_results`, is a list with one `tool_result` block per `tool_use` block. Each entry sets `tool_use_id` to the `id` of the block that requested it. In Python the message follows the assistant's reply in the conversation history:

```python
messages.append({"role": "assistant", "content": response.content})
messages.append({"role": "user", "content": tool_results})
```